# Decision guide: which MCP error for a missing capability?

A Model Context Protocol (MCP) server that follows specification version 2026-07-28 can refuse a request because a capability is absent. The right error depends on which side lacks it. Servers advertise their own capabilities, and clients declare theirs in the request's `clientCapabilities`.

| Situation | Error | Code |
|---|---|---|
| The server does not know the method at all | `MethodNotFoundError` | -32601 |
| The method is gated behind a server capability that the server did not advertise | `MethodNotFoundError` | -32601 |
| Processing the request requires a client capability that the client did not declare | `MissingRequiredClientCapabilityError` | -32021 |

**When the server lacks it.** `MethodNotFoundError` means that the method does not exist or is not available, and it covers any method the server does not implement. Suppose a client calls `prompts/list` on a server that never advertised the `prompts` capability. The server answers with an error object such as this one:

```json
{
  "code": -32601,
  "message": "Prompts not supported",
  "data": {
    "reason": "Server does not support the prompts capability"
  }
}
```

**When the client lacks it.** Code -32601 is the wrong choice if the gap is on the client's side. A server that needs a capability missing from `clientCapabilities` in order to process the request returns `MissingRequiredClientCapabilityError`. Its code, -32021, is also named by the constant `MISSING_REQUIRED_CLIENT_CAPABILITY`. If the transport is HTTP, the response status code MUST be `400 Bad Request`.

One question separates the cases: did the server leave the capability unadvertised (-32601), or did the client leave it undeclared (-32021)?